**Q: I get that Claude Code has subagents, but I'm blanking on what I'd use them for. Any concrete ideas?**

Look for jobs you repeat across tasks, since a subagent is a scoped helper inside one Claude Code session with its own context window and tool limits. Three good examples:

- **A code simplifier** strips needless complexity after the main agent finishes its work.
- **A verifier** runs the app and checks its behavior.
- **A researcher** explores the codebase and reports back without flooding the main context.

The researcher shows why the separate context window is useful: the exploration happens in the subagent's context, and the main session receives the report. Each of these is defined as a Markdown file in `.claude/agents/` with a name, a description and a tool list.